**Showing that participants actually improved**

Funders want to see whether results changed after a program, whether they grew from one year to the next, and whether the organization met its goals. When Claude drafts a nonprofit impact report, it picks out the best-performing metrics from the data it was given and displays these three comparisons in charts and tables. An after-school program's scores before and after tutoring are a typical input. This visual evidence of participant results is gathered in the part of the report called Outcomes & Impact.